**Q: Two quick ones on Claude Code: is there built-in help for writing Claude API apps, and can plugin changes apply without a restart?**

Both arrived in Claude Code 2.1.69. That release added the `/claude-api` skill, which is meant for building applications with the Claude API and the Anthropic SDK. It also added the `/reload-plugins` command, which activates pending plugin changes without restarting Claude Code.

```
/claude-api
/reload-plugins
```

Use the first when the work is an application built on the Claude API, and run the second when plugin changes are waiting to take effect in the current session.